A consultant is adapting an example agent into a starting template for a client and prefers to strip out anything the agent does not need. Two labels near the top of the file look optional, but she is unsure whether deleting them is safe.

Both can go. The agent file of the Docker self-hosted sandbox demo in `anthropics/claude-quickstarts`, `agents/sandbox-demo.md`, carries this `metadata` block in its frontmatter:

```yaml
metadata:
  anthropic_quickstart: self-hosted-sandboxes/docker
  anthropic_cookbook: claude-quickstarts/self-hosted-sandboxes
```

The `anthropic_quickstart` key names the example within the quickstart. The `anthropic_cookbook` key tells Anthropic which quickstart the agent came from. Comments in the file mark each one "Safe to remove." The `tools` entry below them is different: it is required and must stay set to `agent_toolset_20260401`.